**The `source` field of an RBAC Role**

`source` is an object on each RBAC Role returned by the Claude API's List RBAC Roles endpoint (beta, Claude Enterprise organizations only). Its `type` value tells whether the role is `built_in` or `custom`. More values of `type` may be added, so code should not treat every role that is not `built_in` as `custom`.

```json
{
  "source": {
    "type": "built_in"
  }
}
```